**Q: I've been burned by agents that either wrap everything in fallbacks or skip them altogether. How does Modern Web Guidance decide when a fallback is called for?**

The skill in the Modern Web Guidance plugin separates web features into two groups. Features classed as "Baseline Widely available" need no fallbacks. Newer features require progressive enhancement, meaning the newer capability is layered on top of a basic version that still works without it. The plugin's listing in the Claude marketplace says the skill provides nuanced fallback recommendations for each. Its fallback advice to a coding agent therefore depends on which group a feature belongs to, and a single blanket rule is not applied to every feature.